Priya maintains an internal MCP server for her company's build system and wants to add a way to stop long jobs. She starts a slow tool call in the MCP Inspector, stops it midway, and needs to know what her server should be listening for.

Her server is inspected on a legacy connection, meaning the protocol as it stood before the 2026-07-28 revision. Legacy is also the Inspector's default protocol era. On such a connection, cancelling an in-flight tool call makes the Inspector send a `notifications/cancelled` notification, so that is the message her handler has to react to.

She can check the negotiated era on the badge in the **Protocol** tab's Messages header or in **Connection Info**. If it showed a modern connection over Streamable HTTP, the Inspector would close the request's SSE response stream instead of sending the notification.